A podcast network's fact-checking agent verifies one claim after another, and each check leaves a long search result behind. Its developer wrote a helper that slices the oldest messages off the list, which also throws away the back-and-forth that gives the conversation its shape.

Context editing on the Claude API is built for this case. As a long-running agent accumulates turns, it clears stale tool results and thinking blocks from the transcript. The transcript stays lean and the conversation structure is preserved. It suits agents whose old tool outputs no longer matter, like searches for claims already verified. Cleared content is removed rather than summarized.

The feature is in beta: call `client.beta.messages.*` with beta `context-management-2025-06-27` and configure `context_management.edits`. Because Claude Opus 5.6 and Claude Sonnet 5.6 receive no warning before tool results are cleared, test that they save needed findings to memory in time.